A recruiter at a small design agency is about to extend an offer to a remote illustrator in a state where the agency has never employed anyone. She asks whether the review tool can simply work out all of that state's rules.

The `/hiring-review` skill in the employment-legal plugin of Anthropic's claude-for-legal GitHub repository does not research a new jurisdiction in depth on its own. It flags that research is needed and uses the `wage-hour-qa` skill or outside counsel to fill in.

In practice, Claude checks the candidate's state or country against the jurisdiction table in the plugin's CLAUDE.md configuration file. For a remote worker, the home state or country governs. When the place is missing from the table, the skill has Claude flag it in these words: "First hire in [state]. The jurisdiction table doesn't cover this. Research needed before offer goes out."